Aiko, a junior backend developer, asks Claude to add a feature that runs a command-line program from her application's server code. She has heard that launching programs this way can let an attacker slip in extra commands, but she does not know which call is the risky one or what to use in its place.

The Security Guidance plugin in the Claude plugin marketplace gives this case as one of its example warnings. It suggests using `execFileNoThrow()` instead of `child_process.exec()`, and the stated reason is to prevent shell injection, the attack Aiko has heard about. Unsafe `child_process.exec()` calls are among the vulnerability categories that the plugin's listing says it detects. With Security Guidance installed, Aiko would see that kind of suggestion when Claude attempts to write the unsafe call, before the edit proceeds.